A freshly built GoHighLevel workflow stays a draft until the user says yes to making it live, and that yes is a separate step from approving the design. This is the rule described in the Claude marketplace listing for Workflow Builder for GoHighLevel. Two of the plugin's skills reflect it: design-automation saves the draft after approval, and publish-automation puts the workflow live after a last check and the separate yes.